**Counting tokens after upgrading to Python SDK 0.39.0**

Code that counted tokens or fetched a tokenizer directly on the client broke with the 2024-11-04 release of the Anthropic Python SDK, version 0.39.0, because `client.count_tokens()` and `client.get_tokenizer()` were taken out. The substitute offered then handles newer models and every kind of content, images and PDFs among them. It sat in the beta namespace and was named as follows, with arguments left out:

```python
client.beta.messages.count_tokens()
```